**I assumed a Claude Code worktree would come with my packages already installed, but the tests fail on missing modules. What's the recommended way to handle that?**

A worktree that Claude Code starts, for example with `claude -w feature-auth`, is a fresh checkout, and dependencies aren't installed in it. The fix is to keep your project's install command in `CLAUDE.md`, the instructions file that Claude reads. With the command written there, Claude can run the install in the new checkout.

Avoid solving this by listing `node_modules` in `.worktreeinclude`, the repo-root file naming gitignored files that Claude Code copies into each worktree it creates. That list is meant for small files like `.env`, and `node_modules` in it would be copied in full for every worktree.